A restaurant group's operations manager, Hye-jin, wants to give Claude reference material on menu costing, staff rotas and supplier orders. She worries that supplying all of it will bog Claude down when she asks a quick question about just one of those topics.

Agent Skills from Anthropic are designed around this concern. Each skill is a folder of instructions, scripts, and resources. While working on a task, Claude scans the available skills for relevant matches, and it accesses a skill only when that skill is relevant to the task at hand. When one matches, Claude loads only the minimal information and files needed. Anthropic says this keeps Claude fast while it draws on specialized expertise.

Hye-jin can therefore keep three separate skills. A rota question calls for the rota skill, and unrelated skills are left unused.